A bookkeeping product has two parts: a plain chat helper, and a month-end assistant that works through reconciliations in sessions that customers return to over several days. The assistant is built on Claude Managed Agents. The team wants to change the shared workspace's safety settings in the last week of the month and wonders whether reconciliations in progress will carry on.

They won't if the change is turning on Enterprise Frontier Safeguards (EFS). A Claude Platform workspace with EFS refuses some features, and new Claude Managed Agents sessions are among them. Sessions that were already open in the workspace aren't spared either: they stop accepting new messages. Customers midway through a reconciliation couldn't continue it, and nobody could start a fresh one there. The team shouldn't enable EFS on a workspace where the month-end assistant still needs to run.